**Q: If the network stays down, does the Zoom plugin's sample meeting bot just keep retrying forever?**

No, it has a limit. In the Zoom plugin's Meeting SDK Bot (Linux) guide, each call to the example bot's `handleDisconnection` function increments the `reconnectionAttempt` counter. Once that counter reaches `config.reconnect_max_attempts`, the bot gives up: it logs the number of attempts, calls `cleanup()`, reports the failure and returns without scheduling another rejoin.

```cpp
if (reconnectionAttempt >= config.reconnect_max_attempts) {
    cerr << "[RECONNECT] Giving up after " 
         << reconnectionAttempt << " attempts" << endl;
    cleanup();
    notifyFailure("Max reconnection attempts exceeded");
    return;
}
```

The check comes after the increment and uses `>=`, so the disconnection that brings the counter up to the maximum ends the retries.